`livenessProbe` and `readinessProbe` are the two health checks explained by the example Kubernetes Operations skill in the enterprise-devops sample plugin (plugin-dev, anthropics/claude-plugins-official). Liveness restarts unhealthy pods; readiness removes unready pods from the service. The skill's sample checks `/health` after 30 seconds and every 10 seconds, and `/ready` after 5 seconds and every 5 seconds, both on port 8080.

```yaml
livenessProbe:
  httpGet:
    path: /health
    port: 8080
  initialDelaySeconds: 30
  periodSeconds: 10

readinessProbe:
  httpGet:
    path: /ready
    port: 8080
  initialDelaySeconds: 5
  periodSeconds: 5
```